**Distinguishing skill kinds and the toolset in a Managed Agents session**

Anthropic-managed skills and user-created skills are told apart by `type` in the session that `POST /v1/sessions` returns in Claude Managed Agents (beta). Anthropic's example response lists one of each under `agent.skills`:

```json
[
  {"skill_id": "xlsx", "type": "anthropic", "version": "1"},
  {"skill_id": "skill_011CZkZFNu9hAbo3jZPRgTmx", "type": "custom", "version": "2"}
]
```

The same example contains a toolset with an empty `configs` array and a `default_config` that sets `enabled` to `true` and `permission_policy` to `{"type": "always_ask"}`. Its type is `agent_toolset_20260401`, and it is found under `agent.tools`.